**Q: I need to strip a Claude Managed Agents agent of its skills and its multi-agent setup. Same clearing value for both?**

Null works for both, and `skills` has one extra option. In the beta Update Agent endpoint (`POST /v1/agents/{agent_id}`), `skills` is an array that is cleared by an empty array or null. The `multiagent` parameter, which holds the multiagent orchestration configuration, is cleared by null.

```json
{
  "skills": [],
  "multiagent": null
}
```

Each of the two is a full replacement. A new `skills` array becomes the agent's complete set of skills, and a new `multiagent` value replaces the earlier orchestration configuration instead of merging with it. Omit either field to preserve what the agent currently has.